**Authentication events**, found at `platform.claude.com/keys/workload-identity?tab=history` in the Claude Console, lists a workload's token exchanges. It supplies one of two checks for an Idira Secure Workload Access (SWA) workload that uses Workload Identity Federation with a spiffe-helper token file. The tab must show a successful exchange of the JWT-SVID (the workload's short-lived identity token) for an Anthropic access token, and a test request to the Claude API must get a reply from Claude. When both hold, the setup works.